An office manager at an architecture firm has been asked by a colleague to add a presentation tool to Claude. Before agreeing, she wants to know what comes in the package and which outside address it connects to.

The Claude marketplace page for Cue — Beyond Slides answers this under "What's included," where two components appear. The first is Cue, which connects to cue.humanmeetsai.com. The second is cue-decks, which creates and revises animated presentations, pitch decks, workshop slides and print-ready documents in cue.

She can therefore report both things to her colleague. The plugin has one part that makes the connection, named Cue, with the address cue.humanmeetsai.com, and one part that builds and revises the presentations and documents, named cue-decks.